**Briefing: Streams, Connections and Encryption Sizing in MongoDB Atlas (Managed MCP)**

*Audience: engineers who configure and size systems on MongoDB Atlas.*

MongoDB Atlas (Managed MCP) is a Claude marketplace plugin that reaches Atlas clusters through the Atlas Managed MCP Server. Three of its skills address configuration or sizing.

**Stream processing.** The `mongodb-atlas-stream-processing` skill manages workflows for MongoDB Atlas Stream Processing, abbreviated ASP. Its description names five areas: provisioning workspaces, setting up connections to data sources and sinks, running lifecycle operations on processors, diagnostics for debugging, and tier sizing.

**Client connections.** The `mongodb-connection` skill works on the client side. Pools, timeouts and patterns are the parts of MongoDB client connection configuration that it optimizes. It is not tied to one language, and its description extends it to any supported driver language.

**Encryption sizing.** The `mongodb-qe-size-estimation` skill produces estimates. For a collection with Queryable Encryption (QE) enabled, it estimates the storage and memory impact of encrypting fields. Its description carries an explicit warning against using it on collections that rely on Client-Side Field Level Encryption (CSFLE), so the collection's encryption method determines whether the skill applies.

**A point of possible confusion.** Sizing appears in two of these skills with different meanings. Tier sizing for ASP belongs to `mongodb-atlas-stream-processing`, whereas the storage and memory cost of encrypted fields under QE belongs to `mongodb-qe-size-estimation`.